**Q: I'm new to this. What sequences go in the set of known good and known bad examples that Binder Gauntlet checks against?**

The Binder Gauntlet guide calls this the reference panel and recommends one. It is a FASTA file with a few sequences, each with its public source.

- **Positives:** the natural partner or a known binder, cut from a deposited complex.
- **Negatives:** a shuffled positive, one or two unrelated well-folded proteins of similar size, and one or two format-matched binders of *other* targets.
- **Optional:** the target's closest human paralogue and the mouse or cynomolgus orthologue, for specificity and cross-reactivity checks.

For the PD-L1 sample target, `sample/README.md` lists the public sequences, and `backtests.md` shows how they perform in the screen.